The owner of a design agency posts openings that draw only a handful of responses, and he wonders whether better-written postings would change anything. Braintrust, an AI-powered recruiting platform, reported numbers on that question in Anthropic's case study of the company. Half of Braintrust's clients were using its Claude-powered job description generator, an assistant that helps create job postings, and those jobs drew 25% more applicants. Elena Luneva, Braintrust's Chief Product Officer, gave the figures and her explanation together: "50% of clients are already using the job description generator. Those jobs now get 25% more applicants because the descriptions are richer." The agency owner should read the cause, richer descriptions, as Luneva's account, and the figures as Braintrust's results at the time of the case study.